Lucía's script asks Claude to describe thousands of document fragments one at a time, and her first attempt at running several at once updated shared token totals with no protection. `ContextualVectorDB.load_data(dataset, parallel_threads=1)`, a Python method in the Claude Cookbook guide "Enhancing RAG with Contextual Retrieval" (September 13, 2024), shows how to handle both concerns. It submits one job per chunk to `ThreadPoolExecutor(max_workers=parallel_threads)` and gathers results with `as_completed`. The default is one thread, so Lucía raises `parallel_threads` to work in parallel. A lock created as `self.token_lock = threading.Lock()` guards the four shared counters:

```python
with self.token_lock:
    self.token_counts["input"] += usage.input_tokens
    self.token_counts["output"] += usage.output_tokens
    self.token_counts["cache_read"] += usage.cache_read_input_tokens
    self.token_counts["cache_creation"] += usage.cache_creation_input_tokens
```

`usage` is the `response.usage` object from each chunk's Messages API call.